"Allow update?" is all that the pop-up says in a food-truck fleet's dispatch app, and dispatchers can't tell whether the agent means the menu service or the route service. The C# client for Claude Managed Agents (beta) has the details at hand. A tool call event exposes `ID`, `Name` and `Input`, and a call to an MCP server (an external tool server) adds `McpServerName`. The developer writes `Approve` and `RunCustomTool`, both taking the tool's name plus its input as an `IReadOnlyDictionary<string, JsonElement>`. Passing a server-qualified name lets the prompt show which service is involved.

```csharp
bool Approve(string name, IReadOnlyDictionary<string, JsonElement> input) =>
    AskDispatcher(name, input); // your own dialog

// call is a BetaManagedAgentsAgentMcpToolUseEvent
bool allowed = Approve($"{call.McpServerName}/{call.Name}", call.Input);
```

The decision goes back as a confirmation for `call.ID`. If no dispatcher is watching the run, `Approve` should deny.